# How to point the Claude desktop app at an LLM gateway

An LLM gateway is a proxy that an organization runs between Claude Code and the model provider. The Claude desktop app takes its gateway routing from its third-party inference configuration. An organization can deploy that configuration for its users. If yours hasn't, enter it by hand.

## Enter the configuration

1. Select **Help > Troubleshooting > Enable Developer Mode**. The app restarts and gains a **Developer** menu.
2. Open **Developer > Configure Third-Party Inference**.
3. Fill in the gateway's base URL, then the credential and the remaining fields.

The message `Gateway was unreachable` means that the app tried the configured base URL at startup and couldn't reach it. Check the URL and the network path by sending a one-token curl request straight to the gateway's `/v1/messages` endpoint.

## What changes afterward

Once the gateway configuration is active, Anthropic-hosted cloud environments no longer appear in the environment selector. Remote Control, which pairs a live session with a claude.ai account, is unavailable as well.

## Add SSH sessions

SSH sessions under a gateway configuration need Claude Desktop v1.40609.0 or later, and they start out disabled. Check two things before connecting:

* **The host is allowed.** You or your administrator must name the permitted hosts in the `sshHostAllowlist` key of the third-party inference configuration.
* **The gateway address works from the remote side.** The remote machine opens its own connection to the gateway, so a gateway running at `localhost` on your computer can't serve an SSH session.

Another route to remote work is to run the Claude Code CLI on the remote host, with `ANTHROPIC_BASE_URL` and the gateway credential set on that machine.